Getting a website or web app built in minutes, with the generation, design, code and written copy all handled, is the promise made by one plugin in the Claude marketplace on claude.com. That plugin is Website Generator by B12. The speed and the range of tasks are claims from its own marketplace listing. The service behind it is B12, and the address given for contacting B12 is hello@b12.io.